**Q: Exit ticket responses in the ELA lesson skill get sorted three ways, correct?**

Correct. In Anthropic's `k12-lesson-plan-creation` skill, published in the GitHub repository anthropics/k12-teacher-skills, the ELA reference calls for three sort buckets for student responses to the exit ticket, the single closing item of a lesson. The buckets are named:

1. Got it
2. Almost there
3. Needs re-teaching

The criteria for sorting responses into these buckets appear in the lesson plan, in a `cards` block placed after the exit ticket has been pulled in.